`ANTHROPIC_BEDROCK_REGION_PREFIX` changes the preferred prefix of Claude Code's built-in default models on Amazon Bedrock while leaving the models themselves unchanged. It is set instead of pinning. With `ANTHROPIC_BEDROCK_REGION_PREFIX=global`, the `opus` alias resolves to `global.anthropic.claude-opus-5-6`, which is the built-in default carrying your prefix. A pin behaves differently: `ANTHROPIC_DEFAULT_OPUS_MODEL='us.anthropic.claude-opus-4-8'` makes `opus` resolve to `us.anthropic.claude-opus-4-8`, the exact ID you supplied.